A hook that needs to see the images and documents a user sent along with a prompt can read them from its input in the Claude Agent SDK for TypeScript, beginning with version 0.3.348. Each image comes with a file path. The release placed this data on `UserPromptSubmitHookInput`, in a new field called `attachments`.